**`batches` as the working variable for Claude's Message Batches API in Rust**

`batches`, bound with `let batches = client.messages().batches();`, carries a job through Claude's Message Batches API in the Anthropic Rust SDK. The workflow has four steps. Code first builds `BatchCreateRequest` values, then hands them to `create`. It calls `retrieve` repeatedly until the batch has ended, and finally opens the outputs with `results`.

```rust
let batches = client.messages().batches();
let mut batch = batches.create(requests).await?;
while batch.processing_status != MessageBatchProcessingStatus::Ended {
    tokio::time::sleep(std::time::Duration::from_secs(60)).await;
    batch = batches.retrieve(&batch.id).await?;
}
let mut results = batches.results(&batch.id).await?;
```

Here `requests` is the array of `BatchCreateRequest` values from step one.